On an older Docker engine, the image for Anthropic's claude-cookbooks research agent should be built with `DOCKER_BUILDKIT=1`. Docker 23.0+ and Docker Desktop already use BuildKit as their default builder. BuildKit is needed because the build relies on an ignore file with a prefixed name, located next to the `Dockerfile` in `claude_agent_sdk/hosting/` and called `Dockerfile.dockerignore`.